The dependency redundancy audit in Anthropic's "Zero Trust for AI Agents" guide is a check for libraries that duplicate one another. A team points a frontier model at its lockfile and asks which dependencies overlap and what migration would look like. Anthropic describes this as typically a one-hour exercise that surfaces consolidation worth doing. The reason given is that most large codebases accumulate multiple libraries doing the same job, each adding attack surface for no functional gain.